Something looks off in the invoice for a homeowners-association app. It summarizes governing documents with Claude Haiku 5.5, and the developer multiplied all tokens by one flat rate, yet the days with huge covenant bundles cost far more than predicted.

Claude Haiku 5.5 has two sets of prices, and prompt length decides which one applies:

| Prompt length | Input, per million tokens | Output, per million tokens |
| --- | --- | --- |
| At or under 100,000 tokens | $0.10 USD | $0.50 USD |
| Over 100,000 tokens | $0.50 USD | $2.50 USD |

The higher row is called long-prompt pricing, and it raises the output rate as well as the input rate. A prompt of exactly 100,000 tokens still gets the lower prices. The app's forecast should sort documents by prompt length and apply the matching pair of rates to each group.